# Timeline: Claude's Memory in Team and Enterprise Organizations

**August 25, 2026: the announcement.** Anthropic published "Claude's memory works everywhere, and you decide what's in it." It said that the memory Claude uses in chat was now the same memory used in Claude Cowork, so that Claude begins from what it already knows about a user wherever that user works with it.

**August 25, 2026: the rule for organizations.** On Team and Enterprise plans, the announcement set two layers of control. Admins controlled whether memory was available to their organization. Individual users had memory off until they turned it on themselves.

**Later: an update to the announcement.** Anthropic added an update that changed the default for one group only, namely members of most Team and Enterprise organizations created on or after October 31, 2026 (Pacific Time).

**Organizations created before October 31, 2026 (Pacific Time).** Nothing changes for them. Admins control availability, and a member's memory remains off until the member turns it on.

**Organizations created on or after October 31, 2026 (Pacific Time).** In most of them, memory is on by default for members. Two limits remain in place. A member who previously turned memory off using the same account keeps it off. Owners can still turn memory off for the whole organization, which they do in Organization settings.